During a hackathon, a team got their farmers-market price tracker talking to the Claude API from Cloud Run by keeping the access criteria loose. The app is going live, and they want to know where to tighten things.

The place is the `match` block of their federation rule. In Anthropic's Workload Identity Federation (WIF), a single federation issuer, `https://accounts.google.com`, covers Cloud Run, Cloud Functions, App Engine, Compute Engine and GKE with Workload Identity, so rules are what tell workloads apart. Lock `match` to the narrowest scope that fits the use case:

```json
"match": {
  "audience": "https://api.anthropic.com",
  "claims": {
    "sub": "104892101234567890123",
    "email": "inference-worker@my-project.iam.gserviceaccount.com"
  }
}
```

This version names one service account by its full numeric ID and its address, and accepts only tokens requested for that audience. The team should leave out `subject_prefix`, which is never to be used with Google tokens.